**The join config field for the name is always `userName` in Zoom's React Native Video SDK, whatever version I'm on, right?**

Not safely. The React Native Video SDK troubleshooting guide in the Zoom plugin for Claude warns of a `userName` vs `username` mismatch by version, so the spelling can differ depending on which version you use. It lists this among the causes to rule out when a session join fails, with the advice to validate the join config fields and their naming.

The guide does not say which version uses which spelling, so check the name against the version you have installed. If the naming is correct and the join still fails, the guide's other checks are the JWT token's format, expiry and claims, and whether SDK init and provider setup finished before the join.